A string such as `sk-ant-api03-R2D...igAA` in a Claude API response is an abbreviated view of an API key, showing its start and its end. A string such as `apikey_01BcDeFgHjKmNpQrStUvWxYz`, with its `apikey_` prefix, is the key's ID. In the example `APIKey` object that Update API Key (`POST /v1/organizations/api_keys/{api_key_id}`) returns, the abbreviated view is the `partial_key_hint` field and the identifier is the `id` field.